**Q: My Claude Agent SDK script prints a nice final answer, so I figure my subagent did the work. How do I print only that result, and does it prove delegation happened?**

To print only the final result, iterate over the messages from `query()` and check for a `result`. In Python:

```python
async for message in query(prompt=prompt, options=options):
    if hasattr(message, "result"):
        print(message.result)
```

In TypeScript:

```typescript
for await (const message of query({ prompt, options })) {
  if ("result" in message) console.log(message.result);
}
```

That output doesn't prove delegation, though. Claude may have answered directly instead of handing the task to a subagent, the separate agent instance it invokes through the `Agent` tool. Confirming that Claude delegated is a separate step: you have to detect the subagent invocation itself rather than infer it from the printed result.